Before a private-network MCP server can be reached from Claude through MCP Tunnels (private beta), a tunnel has to exist, and Anthropic has to have its CA registered. With Docker Compose, a single one-time service handles both and also generates the CA and server certificate, saving the results in `./tunnel-data/`. First paste the API token at the hidden prompt from `read -rs API_TOKEN && export API_TOKEN`. Afterwards, `sudo cat tunnel-data/tunnel-domain` shows the domain, and the API token must be revoked before the next step. The service is named `setup`, calls the Tunnels API and runs like this:

```shell
docker compose run --rm setup
```